**What the LaTeX to PDF plugin includes**

LaTeX to PDF, a plugin in the Claude marketplace for producing documents such as resumes, papers and slides as PDFs, shows two items under "What's included" on its listing. The first is Pagespool for LaTeX, which connects to `api.pagespool.com`. The second is `latex-to-pdf`, whose description says to use it before writing or compiling LaTeX.